**Some of our Claude uses aren't clearly fine or clearly banned. How should a policy deal with the gray area?**

Give it a middle tier. The example nonprofit AI use policy in Claude Academy's tutorial calls it "ask first," and it holds work that is legitimate but higher-stakes, typically needed by only a few people or a single team. HR matters and client case notes are two examples.

The process has three parts. The staff member takes the use case to the policy owner before starting. The two sides settle on guardrails together. Then the decision gets written down, so the next person with the same need doesn't have to repeat the request. The example text tells staff that most asks end in "yes, and here's how."